A build script logs in to a cloud service with its own token and runs fine on Lena's laptop. When she asks Claude to run it from Slack, the login fails, though the token is valid.

The likely reason is Agent Proxy, which handles Claude's cloud requests in Claude Tag's federated agent access. When an AWS or Google Cloud connection covers a request, Agent Proxy replaces the request's `Authorization` header with the connection's credential. It also rewrites some paths. Both changes stop some requests and tools from working (current behavior, may change).

Lena should check whether the script's host falls under a connection's **Allowed hosts**. Known cases include Docker login to Amazon ECR, npm and pip with AWS CodeArtifact, and `gsutil`. One path rewrite turns `reports//may.csv` into `reports/may.csv` in S3 and Cloud Storage.